**Q: Does the style guide in plugin-dev's `code-quality` sample really rule out `var` completely for JavaScript?**

It does. The file `references/style-guide.md` of the `code-standards` skill, in the sample `code-quality` plugin from anthropics/claude-plugins-official, tells JavaScript and TypeScript code to use `const` by default, `let` when reassignment is needed, and never `var`.

The guide has two more rules for these languages. It asks for function expressions for consistency, and it marks a `function calculateTotal(items)` declaration as "Bad (inconsistent style)". It also prefers async/await over promise chains.

```javascript
// Good
const MAX_RETRIES = 3
let currentTry = 0

const calculateTotal = (items) => {
  return items.reduce((sum, item) => sum + item.price, 0)
}
```